Priya runs observability for a payments team. A few developers have turned on an experimental Claude Code setting in which Claude writes JavaScript that fires off many tool calls at once, and she wants to know where those Bash, Read and Edit calls land in her trace viewer.

The setting is Code Mode, which is off by default. In Code Mode, a tool named `REPL` runs the JavaScript that Claude writes. On Claude Code v2.1.333 or later, OpenTelemetry traces place the calls made by that code under the `claude_code.tool.execution` span of the `REPL` call that ran it. Priya opens a `REPL` call, expands that span, and finds the individual calls nested beneath it. She doesn't need to learn new span types, because calls from code use the same span types as a call that Claude makes directly. Her first check is `claude --version` on each developer's machine.